**Q: My product manager looked at our Claude research assistant and said "it shouldn't cite Wikipedia." I was going to paste that sentence straight into the eval rubric. Any reason not to?**

Yes: generalize it first. Each criterion in an eval rubric should state the principle behind the request, and here the principle is source quality. Write "cites credible sources" instead of hard-coding one domain, since a Wikipedia-only rule would pass an answer that cites some other weak site. While you're editing, compare the criteria with each other and check that no two of them score the same underlying thing. If they do, that one quality gets counted twice in the grade.